Reading a file in Claude Code brings no nested `AGENTS.md` in two situations: the file lies outside the session's project root, or the run is one where the engine attaches nothing to a turn. The second covers `--bare` with its `CLAUDE_CODE_SIMPLE` and also `CLAUDE_CODE_DISABLE_ATTACHMENTS`, each checked via `$.env.get` at every Read. The root can shift through `/cd`, a host's directory change or a worktree move, which restarts the sets of files already delivered and the fallback decision. The agents-md mod's `Read` hook follows such moves by reading `$.session.root()` live.